**Two events that bring a tunnel online**

Dialing in with the tunnel token is one requirement, and having a CA certificate registered is the other. Until both are met, an agent on Claude Platform has no connection to the MCP servers in your private network, even though the Claude Console already shows a detail page for the connection you set up. This is how MCP tunnels (research preview) behave after creation: the Console step provisions the tunnel, and connectivity waits on the tunnel stack you deploy in your own network and on the registered certificate.